Six tools make up the tool list of a Claude marketplace plugin for nonprofit and funder research: `search_organizations`, `identify_mentioned_organizations`, `identify_locations`, `taxonomy_terms`, `knowledge_resources` and `current_date`. The plugin that supplies them is Candid, which brings Candid's nonprofit and funder data into Claude and appears at claude.com/marketplace/plugins/candid.